**Beyond reporting, what day-to-day store work can the Claude for commerce merchant agent help with?**

There are four kinds of work, all part of the merchant agent in the open-source Claude for commerce blueprint.

It presents a daily digest of items needing attention, including low stock, slow movers, and order exceptions. Given material from the operator, it improves listing content and corrects catalog data. For pricing, it recommends price changes and promotions that stay inside the store's guardrails, and it includes a margin preview. On the marketing side, it drafts campaigns with audiences, placements, and budget.

Any write that results from this work is staged for a person to approve before it takes effect.